Six Claude models are available to every Amazon Bedrock customer, while the rest have access criteria that you look up on the Amazon Bedrock model access page in the AWS console. A team planning a project on Claude in Amazon Bedrock (`bedrock-mantle`) can compare its model choice against the open group, which consists of Claude Opus 4.8, Claude Opus 4.7, Claude Fable 5.1, Claude Fable 5, Claude Sonnet 5 and Claude Haiku 4.5.